# Deciding Whether to Use Claude's Two-Step Verification by Text

Work through these questions before enabling texted sign-in codes on a Claude account.

**1. Does it address your concern?**
The feature is meant for the case where someone else gets into your email. After the usual email, Google, or Apple sign-in, Claude sends a six-digit code to your phone by text, and you enter it to prove it's you. If that risk is the one you want to reduce, continue.

**2. Is your account eligible?**

| Your situation | Available? |
|---|---|
| Free, Pro, Max, Ultra, or Team plan | Yes, unless the rows below apply |
| Member of an organization on the Enterprise plan | No |
| Your organization requires single sign-on (SSO) for your email domain | No |

In the last two cases, clicking "Text me a code" during setup brings up a message saying the feature isn't available to you.

**3. Do you have a suitable number?**
It has to be a mobile number from a supported location, able to receive texts. A landline doesn't qualify, and neither does a number created with a calling app.

**4. Will you keep that number?**
Losing the ability to get texts there means losing the ability to sign in. Support can't switch the feature off on your behalf, so choose a number you expect to hold on to.

**5. Can you reverse the decision?**
Yes, you can turn it off yourself. Go to claude.ai in a web browser and open Settings > Account. In the Two-step verification section, click "Turn off" beside Turn off two-step verification, then click "Turn off" in the confirmation dialog. You'll see "Two-step verification is off" and remain signed in. This change is allowed only shortly after a sign-in, and signing in again takes a texted code.